**Looking up Zoom video channel information**

An app that lists Zoom video channels, fetches a channel's details, or lists a channel's permissions, videos or playlists calls five APIs: List channels, Get channel details, List channel permissions, List channel videos and List channel playlists. In the Zoom plugin's classic OAuth scopes reference, kept in the `anthropics/knowledge-work-plugins` GitHub repository, those calls are mapped to `video_mgmt_channels:read` and equally to its admin variant, `video_mgmt_channels:read:admin`.